A consultant has wrapped up a three-month engagement during which Claude helped her keep up with a client's Slack discussions. She no longer needs Claude to look there and wants to undo the link she set up at the start.

Access granted to a Claude connector, the link that lets Claude reach an outside service like Slack, is revocable at any time. She has two places to do it. Inside Claude, she can open **Customize > Connectors** from the left sidebar and disconnect the service. Alternatively, she can revoke the access from the other side, through the third-party service's own security settings, which in this case means Slack's. Either route works, so she can pick whichever application she already has open.